# A field guide to the objects you handle in the Anthropic Python SDK

Calling the Claude API from Python puts four kinds of object in your hands.

**`TypedDict` (what you send).** Nested request parameters, such as an entry in `messages`, are `TypedDict`s: dictionaries whose keys and value types are declared. These declarations drive auto-complete and inline documentation in your editor. VS Code users who want type errors reported as they write should set `python.analysis.typeCheckingMode` to `basic`.

**Pydantic model (what you receive).** A response is a Pydantic model with typed attributes, and the editor completes and documents these too. Two helpers turn a model into plain data:

```python
message = client.messages.create(
    model="claude-opus-5-6",
    max_tokens=1024,
    messages=[{"role": "user", "content": "Name three primary colors."}],
)
as_text = message.to_json()  # JSON string
as_mapping = message.to_dict()  # dictionary
```

A value of `None` on one of these models is ambiguous. A documented field reads as `None` if the API sent `null`, and it also reads as `None` if the API left the field out. The model's `model_fields_set` settles the question: when `message.stop_sequence is None`, finding `"stop_sequence"` in `message.model_fields_set` means the value was null, and not finding it means the field was missing.

**`APIResponse` (the HTTP layer, synchronous).** Methods called through `.with_raw_response` return this object in place of the model. Its `.http_response` attribute holds the `httpx2.Response`.

**`AsyncAPIResponse` (the HTTP layer, asynchronous).** On the async client, `AsyncAnthropic`, those `.with_raw_response` methods return this type. Its `.parse()`, `.read()`, `.text()`, and `.json()` methods must be awaited.